Comparing current assets with current liabilities can be done with or without inventory. Dividing Total Current Assets by Total Current Liabilities yields the Current Ratio. Subtracting Inventory from Total Current Assets before dividing by the same liabilities figure yields the Quick Ratio, so inventory is the only difference between the two. Both definitions are found in `formulas.md`, the formula reference that Anthropic includes with the 3-statement-model skill in its anthropics/financial-services GitHub repository.